"What is the worst this thing could do, and how soon would we know?" A board member at a regional bank keeps putting that question to the technology team about an automated on-call helper. Jason Clinton, Anthropic's Deputy CISO, answers both parts for Anthropic's incident response agent in his CISO's guide to agentic AI.

For blast radius, meaning the scope and severity of damage if the agent is misaligned, the worst outcome Anthropic could construct was some mildly sensitive log lines posted into an incident channel that was already locked down. For observability, every action landed in Anthropic's SIEM, the system where security events are collected and investigated, so anything unexpected would surface in minutes, not weeks. Clinton says the agent wasn't risk-free. Anthropic was comfortable with the risk profile because the agent had a bounded write surface and full audit coverage.